The Eraser listing in the Claude marketplace, which lets Claude work with diagrams, documents and files in a user's Eraser workspace, provides ten tools. In the order listed, they are `get`, `list`, `search`, `generate`, `generateEdit`, `create`, `update`, `delete`, `export` and `selectTeam`. Eight of the names are single lowercase words, while `generateEdit` and `selectTeam` are two-word names written in camel case.